`HookMatcher`, imported from `claude_agent_sdk`, wraps hook callbacks for the `hooks` option of `ClaudeAgentOptions` in the Claude Agent SDK for Python. For `UserPromptSubmit` it is built with `hooks=[...]` alone. The `matcher` argument is omitted because this hook fires on every prompt, leaving no tool name to filter on.

```python
import re
from claude_agent_sdk import ClaudeAgentOptions, HookMatcher

async def my_hook(input_data, tool_use_id, context):
    if re.search(r"\$\d+", input_data["prompt"]):
        return {}
    return {"decision": "block", "reason": "I need a dollar amount to process this."}

options = ClaudeAgentOptions(
    hooks={"UserPromptSubmit": [HookMatcher(hooks=[my_hook])]},
    setting_sources=[],
    permission_mode="default",
)
```